Picture three workspaces, one of which gets a customer-managed encryption key (CMEK). Attaching that key starts Access Transparency, which logs Anthropic personnel's views of covered content, in that single workspace and does nothing for the other two. This outcome assumes the organization does not offer Enterprise Frontier Safeguards to its customers, because that case is evaluated first. It holds on Claude Platform, Claude Platform on AWS, and Claude Models on Google Cloud (Anthropic managed).